**`not_found_error` messages for organizations, roles, and groups**

`not_found_error` with status 404 is the Claude Compliance API's reply when a path ID matches no record the calling key can read. For `org_uuid`, the message names the organization:

```text
The "ce86b5f3-7c16-48b3-a9f3-e1d2c4b8a0f1" organization does not exist or the requester is not authorized to access it.
```

For `role_id` it is `Role not found.`, and for `group_id` it is `Group not found.` Roles and groups can be deleted, and organizations can be unlinked from the parent tree. Compare the ID with the corresponding list endpoint and review recent organization, role, or group activities in the Activity Feed.